The cold-start-interview skill of the privacy-legal plugin (anthropics/claude-for-legal repository) caps how much Claude asks at once during setup. The limit is 2-3 answerable prompts in a turn, and subparts count toward it: "One question with 5 subparts is 5 questions." The skill's test is whether the user can answer without scrolling, so a batch that does not fit on one screen is too large. Where possible, it prefers structured tap-through questions, which need neither scrolling nor typing.